Roughly 80 percent of Anthropic's sales org adopted one internally built package within months of its launch, the company reported on June 5, 2026. Most of the other 20 percent were new hires, and its builder, Jared Sires, saw them as the next challenge, given that faster ramping was the specific purpose of the skills. Installation takes minutes. The package bundles skills and Model Context Protocol (MCP) connectors from tools Sires builds with Claude Code, and it ships through Claude Cowork as the Sales plugin.